The `anthropic_beta_claude_tag_bundle_target` data source in the Anthropic Terraform provider has two required arguments, both of type String. `bundle_id` is the Bundle's identifier and starts with `capp_`. `target_id` is the identifier of the Bundle Target, meaning the attachment of that Bundle to one Slack channel or one Slack workspace, and it starts with `btgt_`. A configuration has to supply both values.

```hcl
data "anthropic_beta_claude_tag_bundle_target" "example" {
  bundle_id = "capp_..."
  target_id = "btgt_..."
}
```